`Checkout` in the C# and Go SDKs, written `checkout` elsewhere, is a setting on the `github_repository` resource that selects a branch or commit to check out. In Claude Managed Agents (beta), the skills that a session discovers in `.claude/skills` match that checked-out state. A resource that names a commit yields the skills as they existed at that commit. When the setting is absent, discovery uses the repository's default branch.